To see all the hookify rules set up in a project at once, there is a dedicated helper command. Hookify lets users create custom hooks that prevent unwanted behaviors without editing complex `hooks.json` files, and each rule is kept as a small markdown configuration file. The overview of those rules comes from `/hookify:list`, which is defined in the file `plugins/hookify/commands/list.md` within the hookify plugin of Anthropic's claude-plugins-official repository on GitHub.